Fine-grained tool streaming, which sends tool input as Claude generates it without server-side buffering, has stable status on all of its platforms: the Claude API, Amazon Bedrock, Amazon Bedrock (bedrock-runtime), Claude Platform on AWS, Claude Models on Google Cloud (Anthropic managed), Claude Models on Google Cloud (Google managed), and Microsoft Foundry. The feature is eligible for zero data retention (ZDR), and restrictions apply to Covered Models.